**A user-set quality level versus "within noise of baseline"**

During latency work on a Claude API app, the user may state how much quality a faster configuration has to keep. That stated bar decides whether a candidate passes, even though the eval hill-climb loop would ordinarily check for a score within noise of the baseline. With no bar from the user, the two tests coincide. The reason is precedence: for a latency goal, the latency optimization rules override the hill-climb loop, and they bring their set-aside tasks and final re-run with them.